Kenji's Claude Code sandbox can reach GitHub and the npm registry. He has already swapped his GitHub token for a placeholder, yet he wants the real token to go to GitHub's API and not to every host on the allowed list.

The `injectHosts` field on a `mask` entry in `sandbox.credentials.envVars` lists the hosts where the sandbox proxy can substitute the real value. Without it, the proxy can substitute most variables' real values on requests to any allowed host. Each listed host must also be allowed by `sandbox.network.allowedDomains`.

```json
{
  "sandbox": {
    "credentials": {
      "envVars": [
        { "name": "GITHUB_TOKEN", "mode": "mask", "injectHosts": ["api.github.com"] }
      ]
    },
    "network": {
      "tlsTerminate": {},
      "allowedDomains": ["api.github.com", "*.npmjs.org"]
    }
  }
}
```

Matching ignores ports. If Kenji later targets an IPv6 destination, he writes the bare compressed address without brackets, such as `"::1"`.